Ingeborg, a QA lead, uses a prompt-based stop hook in Claude Code, a stop hook evaluated by a model. She would like to pick which model does the evaluating. Her list has other items too: a hook in an SDK project that needs its own time limit, and an output style that her team wants to pass around.

Claude Code 2.0.41 addressed each one. It added a `model` parameter to prompt-based stop hooks, allowing users to specify a custom model for hook evaluation. The SDK gained support for custom timeouts for hooks. Plugins gained support for sharing and installing output styles.

One more 2.0.41 change helps when she brings a web session over: teleporting a session from web automatically sets the upstream branch.